**Tone and signer questions in `demand-draft`**

Among the posture questions in the `demand-draft` skill (litigation-legal plugin, Anthropic's claude-for-legal repository) are two about voice and authorship. The tone question offers measured, assertive or aggressive, and says the choice depends on the relationship, the amount and whether litigation is likely. The signer question offers the user, the client, the GC (general counsel), or instructed solicitor/counsel. The skill's instruction to Claude is "Don't assume." It also directs Claude to read prior demand correspondence in the matter file, if there is any, because that correspondence establishes the register.